Securing agents, in addition to observing and evaluating them, is the combination that points to Splunk among Anthropic's partners for OpenTelemetry tracing of Claude requests. When the aim is a single platform that unifies observability and evaluation for AI, the description matches Arize AI. Both take in request records from the Claude API and the Anthropic SDK through OTLP (OpenTelemetry Protocol), as does any other platform that accepts the protocol.